**Writing the `use` lines at the top of my PHP file. Do all the `BetaManagedAgents...` classes share one namespace?**

They are split. For Claude Managed Agents (beta), the Claude PHP SDK puts the toolset, permission policy, web tool config and MCP classes in `Anthropic\Beta\Agents`. The agent reference that you pass to `$client->beta->sessions->create()` is in `Anthropic\Beta\Sessions`, even though its name contains "Agent". A file that creates an MCP agent and then starts a session imports from both:

```php
use Anthropic\Beta\Agents\BetaManagedAgentsAgentToolset20260401Params;
use Anthropic\Beta\Agents\BetaManagedAgentsAgentToolsetDefaultConfigParams;
use Anthropic\Beta\Agents\BetaManagedAgentsAutoPolicy;
use Anthropic\Beta\Agents\BetaManagedAgentsMCPToolsetParams;
use Anthropic\Beta\Agents\BetaManagedAgentsURLMCPServerParams;
use Anthropic\Beta\Agents\BetaManagedAgentsWebFetchToolConfigParams;
use Anthropic\Beta\Agents\BetaManagedAgentsWebSearchToolConfigParams;
use Anthropic\Beta\Sessions\BetaManagedAgentsAgentParams;
```

Only the last line uses the `Sessions` namespace.